Dana, a QA engineer, watches a colleague launch an autonomous coding run and asks what the agent is supposed to do at the very start, before features get implemented one at a time.

In the Autonomous Coding Agent Demo from Anthropic's claude-quickstarts repository, session 1 belongs to the Initializer Agent, the first half of a two-agent pattern. It has four jobs. It reads `app_spec.txt`, the specification of the application to build. It creates `feature_list.json` with 200 test cases. It sets up the project structure, and it initializes git.

That groundwork matters because each session runs with a fresh context window, and progress is persisted through `feature_list.json` and git commits. The Coding Agent, which takes over in sessions 2 and later, marks features as passing in the list the initializer wrote. For Dana, `feature_list.json` is the file to review after the first session.